A freelance designer had two aims for her day at a Tokyo event about Claude. She wanted to watch a demonstration whenever she had a spare moment, and she wanted time to ask about a problem in her own project. She did not know which of these needed a booking.

The agenda for Code w/ Claude 2026 Tokyo divided its sessions among three tracks: a Founder stage, a Builder stage and workshops. Each session listing carried one of those labels.

Demos and office hours both ran all day alongside the sessions, but they worked differently. Demos were drop-in, and attendees could stop by for one between sessions. Office hours required signing up in advance, and they were held in English. The designer therefore signed up for office hours ahead of time and left the demos unplanned, fitting them into gaps between her stage sessions and workshops.